`npm pkg set type=module` is the middle of three npm commands that prepare a TypeScript project for the Claude API. It comes after `npm init -y` and before `npm install @anthropic-ai/sdk`, which adds the Anthropic TypeScript SDK. In the Claude API quickstart they are run inside a new `claude-quickstart` directory:

```bash
mkdir claude-quickstart && cd claude-quickstart
npm init -y
npm pkg set type=module
npm install @anthropic-ai/sdk
```

Once the program is written to `quickstart.ts`, it is started with `npx tsx quickstart.ts`.